# Design note: the reach of `claude-config` in Claude Approvals

Claude Approvals supports applying identical pull request rules throughout a GitHub organization. The rules are written as `.claude/approvals.yml` in a config repository named `claude-config`, then merged into its default branch. This *organization policy* affects only repositories where the Claude GitHub App is installed. Since one file influences many repositories, four consequences deserve planning.

**Access.** Push rights on the default branch of `claude-config` amount to control over the review rules of the other repositories. That branch should be protected.

**Errors.** Organization policies are on by default. An invalid policy file therefore makes the **Claude Approvals** check fail in the organization's other repositories as well as in `claude-config`. Observe mode (`mode: observe`, under which the check shows what rules would decide) gives no shelter from this failure.

**Billing.** A rule that uses Code Review or a custom classifier can incur charges for runs in each repository it matches. This also holds in observe mode. The breadth of a rule's `paths` thus sets how widely runs can be billed: `"org:**"` matches every file of every repository, while `"org:web-*/src/**"` is confined to the top-level `src` folder of repositories whose names begin with `web-`.

**Classifier names.** A custom classifier that organization rules depend on is stored in `claude-config`. The name used for it depends on where the reference is written:

| Referencing file | Name |
| :- | :- |
| The organization policy in `claude-config` | `repo/<name>` |
| A policy file in another repository | `org/<name>` |